**Sandboxes refuse to start if they can reach a blocked address. How do I dry-run that check by hand on self-hosted Claude Managed Agents, and which pod do I use?**

Pick a running sandbox pod in which no session has run a command. Before upgrading in `closed` or `gateway` egress mode, repeat this for each address and port that the startup checks test in your mode, such as `1.1.1.1` on ports 53, 80, and 443:

```bash
kubectl -n cma exec <pod-name> -c worker -- nc -z -w 3 <address> <port> && echo reachable
```

Three outcomes are possible. The word `reachable` means the startup check would fail. If `kubectl` reports only the exit code, the address is blocked. An error about the pod or about `nc` itself means that no test took place.